A contractor has inherited a Zoom Virtual Agent integration from a previous team and needs to add a link to the client's returns page. The existing code opens addresses through a command, and he wants to know whether to copy that pattern. According to the Virtual Agent 5-Minute Runbook in the Zoom plugin, part of Anthropic's anthropics/knowledge-work-plugins repository, he should not.

The runbook's drift check says to treat the `openURL` command path as legacy/deprecated and to prefer DOM links or `window.open`. A DOM link is an ordinary link element in the page. He therefore builds the new link one of those two ways instead of extending `openURL`. If the integration also runs in an Android or iOS app, the runbook's native bridge step asks him to verify that a URL policy for `target="_blank"` and `window.open` is implemented.